**Advisor tool (beta) pairing rules for Claude Mythos 5.2 executors**

The advisor tool, currently in beta, pairs an executor model with an advisor model that must be at least as capable. A Claude Mythos 5.2 executor accepts two advisors: Claude Mythos 5.2 and Claude Fable 5.2. Naming Claude Mythos 5.1 or Claude Fable 5.1 as its advisor produces a 400 error. The rule is identical for a Claude Fable 5.2 executor, where the advisor's `model` must be `claude-fable-5-2` or `claude-mythos-5-2`.